Hana built an internal dashboard that shows a green tick beside a team's role as soon as an admin asks for an extra capability for it. A colleague asks whether the tick means the capability really works yet. It does not prove that. Her dashboard reads the activity type `rbac_role_grant_updated` from Anthropic's Compliance API:

```
GET /v1/compliance/activities?activity_types[]=rbac_role_grant_updated
```

This type means that an admin requested a capability grant for an RBAC (role-based access control) custom role, or removed it. It captures the admin's change to the role and nothing further; whether the grant is currently in effect on the role is reported separately. The same type also covers removals, so an entry is not always a request. Hana drops the tick and relabels the column "admin changed the grant".